Hiroshi maintains a mobile game and forwards bug reports to his engineers. He wants a chat button that judges how serious a report is and also checks his tracker's web endpoint. So far he has used keyword matching and a separate script.

In the Claude Agent SDK email-agent demo, a TypeScript action handler, the function that runs when the user clicks an Action, can do both through its `ActionContext`. For AI, `context.callAgent<T>` takes a required `prompt` plus optional `systemPrompt`, `tools` and `maxTokens`, and returns `Promise<T>`. For external APIs, `context.fetch(url, options?)` resolves to a `Response`.

```typescript
const priority = await context.callAgent<string>({
  prompt: `Assess the priority of this bug report: ${params.reportText}`,
  systemPrompt: "You triage bug reports for a mobile game.",
  maxTokens: 200
});

const response = await context.fetch(params.trackerUrl);
```

Here `reportText` and `trackerUrl` are parameters that Hiroshi declares in his own template.